An online auction house tags each lot with a category and an era. Responses from Claude Opus 5.6 show a few words plus a blank reasoning section, so the developer assumed no reasoning was charged and kept the output cap tiny. The billed output is larger than the visible tags suggest.

Those blank sections are `thinking` blocks, which Claude Opus 5.6 returns empty by default. The model still thought. Thinking tokens are billed as output tokens and count toward `max_tokens` even when their text isn't returned, so the cap has to leave room for them.

Thinking can't be disabled on this model. To spend fewer tokens, lower the effort level, which controls how much it thinks. In Python:

```python
client.messages.create(
    model="claude-opus-5-6",
    max_tokens=16000,
    output_config={"effort": "low"},
    messages=[{"role": "user", "content": "..."}],
)
```